To check one person's Workspace membership from the command line, set the shell variables `WORKSPACE_ID`, `USER_ID` and `ANTHROPIC_API_KEY`, then run:

```bash
curl https://api.anthropic.com/v1/organizations/workspaces/$WORKSPACE_ID/members/$USER_ID \
    -H 'anthropic-version: 2026-10-21' \
    -H "Authorization: Bearer $ANTHROPIC_API_KEY"
```

Both IDs go into the URL on `api.anthropic.com`, and two headers accompany the request: the optional `anthropic-version` and `Authorization`. What this command invokes is the Claude API's Get Workspace Member endpoint, documented under the beta organization endpoints.